Overnight, the "declined" rate on a sports-recap generator's metrics page jumped from a sliver to 100 percent, although every recap was published normally. The only change in the deploy was turning on Resumable Messages.

The counter incremented whenever a Claude API response had a non-null `stop_details`. That shortcut had worked because `stop_details`, the object that describes a refusal, is ordinarily `null` for every other stop reason. With Resumable Messages on, every response has `stop_details`, and its `type` repeats the value of `stop_reason`. The object's presence then says nothing about whether the request was declined.

The repair, in Python on the parsed JSON body:

```python
# was: declined = response["stop_details"] is not None
declined = response["stop_reason"] == "refusal"
```

Comparing `stop_reason` with `"refusal"` gives the right count whether Resumable Messages is on or off.